**`connector_name` and `connector_display_name`**

In the Claude API's Get Connector Usage response (`GET /v1/organizations/analytics/connectors`; Claude Enterprise plan, `read:analytics` scope), `connector_name` is each row's stable key for sorting and pagination. Some rows carry an opaque connector id in it rather than a readable name. On those rows, `connector_display_name` supplies a human-readable name, resolved at request time from the organization's connectors, including connectors that have since been removed. The connector name filter also matches such rows by their display name:

```
filter[]=connector_name:{value}
```